A security administrator at a pharmacy benefits firm is about to hand a batch of add-ons to staff and expects an automated check to flag anything risky first. The firm's Claude Enterprise organization has applied the HIPAA configuration, the setting that brings Claude Code (local mode) and Cowork (local mode), sessions on a member's own computer, under its Business Associate Agreement (BAA) with Anthropic.

The check he has in mind is skill and plugin security scanning, and it isn't available while the HIPAA configuration is applied. The review falls to his organization: each skill and each plugin should be examined before it is provided to members. Passing his review doesn't change coverage. The BAA doesn't cover organization-provided skills or the organization plugin marketplace, which stay off until an Owner turns on **Skills** in **Organization settings > Plugins & skills**, so members must keep protected health information out of them.